**Why the Playwright script has no server code**

No server startup code appears in the script below, and none is needed: by the time `page.goto('http://localhost:5173')` runs, the server is already running and ready. What remains is browser work inside `with sync_playwright() as p:`, from launch through the wait to `browser.close()`. Server management is done automatically by `scripts/with_server.py`, the helper in Anthropic's webapp-testing skill through which the script is run.

```python
from playwright.sync_api import sync_playwright

with sync_playwright() as p:
    browser = p.chromium.launch(headless=True)
    page = browser.new_page()
    page.goto('http://localhost:5173')
    page.wait_for_load_state('networkidle')
    # ... your automation logic
    browser.close()
```